**Step 3 of tres-report-create: download and analyze**

Step 3 is the optional last stage of the `tres-report-create` skill in the TRES Finance plugin for Claude Code, used when the user wants the data analyzed and not just linked. It loads the file with pandas:

```python
import pandas as pd, requests
from io import BytesIO

resp = requests.get("<presigned_url>")
resp.raise_for_status()
df = pd.read_csv(BytesIO(resp.content))
print(df.shape, list(df.columns))
print(df.head())
print(df.dtypes)
```

After `df.head()` and `df.dtypes` comes the requested analysis with `groupby`, `value_counts`, `describe` or `pivot_table`. Money is formatted as `f"${value:,.2f}"`, large frames are summarized, and `tres-report-analyzer` offers deeper per-report guidance.